The brevo-contacts-and-consent skill is part of Brevo Skills – Automations.app, a plugin listed in the Claude marketplace. It prepares a Brevo contact import or migration. The listing gives it two further duties: preserving channel consent and blocklists, and validating attribute mappings.